**What makes an agent a sub-agent**

A sub-agent in Claude Managed Agents is an ordinary agent that appears on a coordinator's list, according to Anthropic's Research Desk workshop. The workshop demonstrates this with its filing analyst, which coordinates two specialists, a financials extractor and a risk analyst. Participants give the analyst a multiagent coordinator roster, made of those specialists and `{ type: "self" }`, and attach a skill to it as well. That work is done in Act 2, "Staff the desk", under the stub named TODO(workshop-3).